**Worked example: the third attempt at market scan**

Market scan is a research tool at World Wide Technology (WWT), a global technology solutions provider. Its history, as Anthropic's case study of WWT tells it, shows how building internal tools changed once business teams had Claude.

**The need.** WWT's sales engineers wanted a tool for preparing customer conversations.

**The bottleneck.** Building such tools fell to IT, whose list was already long. Since 2023, WWT's CEO has asked each executive to own a plan for growing AI in their area, and about 50 leaders review progress every Monday morning. Requests for new tools consequently came in faster than IT could build them. Sellers and sales operations, the people closest to the work, usually knew which tools would help and still had to wait.

**Attempts one and two.** Market scan failed twice under traditional delivery. "We tried and failed twice to build that application," said Marc DeSantis, Senior Director responsible for WWT's AI Center of Excellence.

**Attempt three.** Business teams prototyped the tool with Claude and shaped it the way they needed it to look, and this time it came together.

**The result.** Market scan handles the research behind each customer engagement, which leaves sales engineers more time for the conversation itself.

**The general pattern at WWT.** Business teams first prototype the tool they need in Claude. IT then picks up the prototypes that prove themselves and hardens them into enterprise applications. According to Greg Schloemann, VP in WWT's AI Transformation Office, having the owners of a process build first shows IT how the work really runs, and the question becomes how to harden the prototype into something every employee can use.